**Quality guidelines and process steps**

Quality guidelines and process steps are the two main approaches to being specific in a prompt for Claude, as described in Claude Academy's Claude with Amazon Bedrock course. Quality guidelines are a list of qualities that the output should have. Process steps are specific steps for the model to follow. The approaches are not exclusive, and professional applications often use both together.